How many credits are left on an organization's account, how many were used and how many expired are all reported in Claude for Government by the credit panel, under the label Credits remaining, in the Self-managed tiers view of the Analytics page. Not everyone gets this panel. An organization that shares its billing account with others and doesn't manage that account won't see it, although a tenant administrator sees it regardless of either condition.